`Agent` and `EnvironmentID` are the two references in a C# request to start a Claude Managed Agents (beta) session. `Agent` takes the ID of an existing agent and `EnvironmentID` takes the ID of an existing environment. The example also sets `AsyncTools` to a `BetaManagedAgentsSessionAsyncToolsEnabledParams`. The returned object carries the new session's `ID`.

```csharp
using Anthropic.Models.Beta.Sessions;

var session = await client.Beta.Sessions.Create(new()
{
    Agent = agent.ID,
    EnvironmentID = environment.ID,
    AsyncTools = new BetaManagedAgentsSessionAsyncToolsEnabledParams(),
});
```